**Q: New to this. What do I put in `jwt_secret` for the Claude apps gateway? Can I just paste a random string into the file?**

Keep the secret out of `gateway.yaml`. The `session` section configures the bearer tokens that the Claude apps gateway mints, and `jwt_secret` is its secret. Generate a value with OpenSSL:

```bash
openssl rand -base64 32
```

Store the output in an environment variable and reference that variable from the file:

```yaml
session:
  jwt_secret: ${GATEWAY_JWT_SECRET}
  ttl_hours: 1
```

The gateway resolves `${GATEWAY_JWT_SECRET}` at boot, and boot fails if the variable is undefined. The second key, `session.ttl_hours`, sets the lifetime of the tokens; here it is one hour.